# How to Prepare a Unity Project for the Zoom Video SDK

This checklist follows the Unity Video SDK skill in the partner-built Zoom plugin, a Claude plugin published in Anthropic's knowledge-work-plugins GitHub repository. The skill lists three prerequisites and two notes on versions and feature parity.

**1. Have a Unity project with the package.** The skill calls for a Unity project with the packaged `ZoomVideoSDK.unitypackage`.

**2. Provide a backend token endpoint.** In the skill's implementation path, the very first step is that the backend generates a short-lived Video SDK token. Token generation is therefore a backend job, and the endpoint is a prerequisite alongside the Unity project.

**3. Arrange microphone and camera permissions.** These permissions are platform-specific, and the skill requires them on the target builds. Work through each platform you plan to build for.

**4. Check feature availability.** The Zoom Video SDK reaches Unity through a wrapper, and the skill warns: "Unity wrapper version may lag native SDK versions." Its advice follows from that possibility: "Validate feature availability before promising parity with native platforms." A feature seen in a native SDK should be confirmed for the Unity wrapper before anyone commits to it.

The skill links two references:

- Docs: https://developers.zoom.us/docs/video-sdk/unity/
- API reference: https://marketplacefront.zoom.us/sdk/custom/unity/index.html